**"Upgrade to a new release" for Claude Enterprise MCP tunnels**

"Upgrade to a new release" is the procedure where a move to a new MCP tunnel release begins in Claude Enterprise. It verifies the release and prepares it. Once that work is done, it sends the operator on to the general steps for applying a change, which roll an edit out to the running tunnel stack with Helm, Argo CD, `kubectl apply` or Docker Compose.